# Troubleshooting: corrections and errors go missing after compaction

**Symptom.** Your Claude API chat application replaces its history with a summary, a step called compaction. The summary no longer mentions a rejected approach, the user's "don't do X" has disappeared, and space has gone to greetings.

**What to check.** Compare your summarizing prompt with `SESSION_MEMORY_PROMPT` in the Claude Cookbook's "Session memory compaction" recipe (Anthropic Python SDK, `claude-sonnet-4-6`).

*Is there a place for mistakes?* The recipe's summary format includes an Errors & Corrections heading for problems and their resolutions, approaches that failed (so they aren't retried) and user corrections. Those corrections are copied word for word, since they represent learned preferences.

*Is anything declared untouchable?* A `<preserve-rules>` block names what must survive whenever it is present: exact identifiers, verbatim error messages, corrections and negative feedback from the user, specific values, formulas or configurations, technical constraints or requirements that were discovered, and the precise state of unfinished work.

*Does the prompt say what to throw away, and in what order?* The recipe handles this with the following block:

```
<compression-rules>
- Weight recent messages more heavily—the end of the transcript is the active context
- Omit pleasantries, acknowledgments, and filler ("Sure!", "Great question")
- Omit system context that will be re-injected separately
- Keep each section under 500 words; condense older content to make room for recent
- If you must cut details, preserve: user corrections > errors > active work > completed work
</compression-rules>
```

**Fix.** Add whichever piece is absent. Under these rules each section is asked to stay below 500 words, older material shrinks to make room for newer material, and finished work is the first of the four ranked categories to lose detail. User corrections are the last.